A backend developer spends most of her day with a coding agent and keeps switching windows to look up what colleagues said in the team chat. She wonders whether the agent could read and write in that chat itself.

The Slack plugin is made for this. It is listed under `partner-built/slack` in Anthropic's knowledge-work-plugins repository on GitHub, and it contains the configuration needed to integrate Slack with two tools: Cursor IDE and Claude Code. With the plugin set up, her agent interacts directly with her Slack workspace. She can ask in natural language to search messages, send communications or manage canvases, which are formatted documents that can be created and shared in Slack. Her workspace administrator must approve MCP integration before she can use it.